Riders text a city bus agency's route helper, which still pairs an older Claude model with the prompt written at launch. The agency wants to move to a current model and spend less, with answers no worse than today's. A scored set of rider questions already exists.

This is the typical occasion for an eval-driven cost-reduction search: a migration from an older model and prompt to a current one, aiming to reduce cost at equal-or-better quality. It is the procedure that an eval hillclimb loop follows when the stated goal is cost.

The developer works in order. First comes prompt-caching health, re-verified after every lever change. Next is an audit of the prompt and request parameters, since dated content corrupts later comparisons. After that, model and effort are searched together. Had the agency lacked an eval, a separate checklist with the model change last would apply.